**I'm new to the Zoom Video SDK on Windows, and I'd like my app to tell apart being kicked out, the host ending things, and a timeout. Does the SDK have names for those cases?**

It does, in the enum `ZoomVideoSDKSessionLeaveReason`, which names the reasons for leaving a session. The partner-built Zoom plugin's Windows reference (anthropics/knowledge-work-plugins) lists six values:

```cpp
enum ZoomVideoSDKSessionLeaveReason {
    ZoomVideoSDKSessionLeaveReason_EndByHost,
    ZoomVideoSDKSessionLeaveReason_HostEndForAll,
    ZoomVideoSDKSessionLeaveReason_KickedByHost,
    ZoomVideoSDKSessionLeaveReason_Timeout,
    ZoomVideoSDKSessionLeaveReason_SessionIdleTimeout,
    ZoomVideoSDKSessionLeaveReason_Default
};
```

Three of the names mention the host: `EndByHost`, `HostEndForAll` and `KickedByHost`. Two mention a timeout: `Timeout` and `SessionIdleTimeout`. The sixth is `Default`. All six carry the prefix `ZoomVideoSDKSessionLeaveReason_`.